An aquarium care chat resends its history to Claude each turn. The first request had 10 blocks and the second has 15, and the developer wonders whether a longer request can reuse anything when no stored text matches its full length.

Prompt caching in the Claude Messages API allows such a partial match. With `cache_control` on the final block of each request, turn 1 writes an entry at block 10. On turn 2 the breakpoint, meaning the marked block, is block 15, which has no entry yet. The lookback walks backward, within its 20-block window, and hits the entry at block 10. Only blocks 11 through 15 are processed fresh, and a new entry is written at block 15 for the next turn to find.

Blocks 1 through 10 are billed as a cache read, at a price that differs by model, and the new content as a cache write.